**`actor`, `read_reason`, and `content_unavailable_reason` can gain new types**

`actor`, `read_reason`, and `content_unavailable_reason` are fields in a flagged message read from the Safety Cases API, which is in beta and belongs to Anthropic's Compliance API. The first two are at the top level of the result, and the third is inside `details`. Anthropic can add types to all three beyond current ones such as `user_actor` or `safeguards_review`. Client code should accept a type that it doesn't recognize.